**Exercise with solution: two terminals, one EFS setup**

*Problem.* A platform is preparing Enterprise Frontier Safeguards (EFS, in beta) for Claude on Google Cloud. It still has to save its buckets with Anthropic. One linked project also has Google's data sharing on for two Claude models, `MODEL_A` and `MODEL_B`, at the `us` endpoint. The platform doesn't use the Cyber Verification Program; if it did, it would ask its Anthropic account team before changing data sharing or data retention. Write the shell commands for both jobs.

*Solution, Anthropic side.* Saving storage uses the Admin API, so the API key is cleared and an admin token is exported:

```bash
unset ANTHROPIC_API_KEY
ant auth login --profile admin --admin
export ANTHROPIC_AUTH_TOKEN=$(ant auth print-credentials \
  --profile admin --access-token)
```

Python scripts started from this shell create a bare `anthropic.Anthropic()` client. The token doesn't last long, and a 401 error calls for rerunning the `export` line.

*Solution, Google side.* Once storage is active, one `setPublisherModelConfig` request turns off both data retention and data sharing, but only for the project, model and endpoint in its URL. Two models on one endpoint need two requests:

```bash
for model in MODEL_A MODEL_B; do
  curl "https://aiplatform.us.rep.googleapis.com/v1beta1/projects/PROJECT_ID/locations/us/publishers/anthropic/models/${model}:setPublisherModelConfig" \
    -H "Authorization: Bearer $(gcloud auth print-access-token)" \
    -H "content-type: application/json" \
    -d '{
      "publisherModelConfig": {
        "claudeFeatureConfig": {"advancedAiEnabled": false},
        "dataSharingEnabledProvider": "MODEL_PROVIDER_UNSPECIFIED"
      },
      "updateMask": "claudeFeatureConfig.advancedAiEnabled,dataSharingEnabledProvider"
    }'
done
```

The bearer token here comes from gcloud. The host `aiplatform.us.rep.googleapis.com` and the location `us` belong together, and if either setting were on at another endpoint, the requests would be repeated with that endpoint's own host and location.